**How to read cost and token figures from the Claude Agent SDK for TypeScript**

Result messages report spending through `total_cost_usd` and through `modelUsage`, which holds per-model figures such as `costUSD`. These steps help a host interpret them correctly.

1. **Check which price table was used.** Version 0.3.246 added `modelUsage[*].costBasis`, whose value is `'list'`, `'managed'` or `'unknown'`. It reports the price table from which each model's `costUSD` was computed, so store it next to the amount.

2. **Know where custom pricing can come from.** The same release added `modelPricing` support in the `managedSettings` option. This applies to hosts that set `CLAUDE_CODE_PROVIDER_MANAGED_BY_HOST`. An admin-managed settings source that sets `modelPricing` still wins over the value the host passes.

3. **Do not apply the US-only multiplier yourself.** Version 0.3.239 made `total_cost_usd` and `modelUsage.costUSD` include the 1.1× US-only-inference (data residency) multiplier when the response reports `inference_geo: "us"`. Multiplying again would overstate the cost.

4. **Note the moment that a delayed result describes.** In one-shot mode, a result can be held back for background subagents. Version 0.3.239 changed such a result to report `total_cost_usd`, `duration_api_ms` and `modelUsage` as of its release, and no longer as the snapshot taken at the end of the turn.

5. **Treat thinking tokens as part of output tokens.** Version 0.3.257 added `thinkingTokens` to `ModelUsage` as a subset of `outputTokens`. Adding the two numbers counts thinking twice. That release also fixed `usage.output_tokens_details.thinking_tokens` on result messages, which had reported 0 instead of the session's real count. A stored 0 from an earlier version therefore does not show that no thinking took place.